A team lead reviewing a finished report on an industrial company wonders how much of it was newly written and how much came from earlier work. Anthropic's initiating-coverage skill, in the equity-research plugin of anthropics/financial-services, sets the mix in the content reuse strategy of its Task 5 (Report Assembly) reference. Task 1 company research makes up 40-50% of the report, converted to Word with charts added. Task 2/3 model and valuation data make up 30-40%, as extracted tables plus written interpretation. Original writing is 10-20%: investment thesis, projection assumptions and scenario analysis. The reference gives its reasons. The approach avoids rewriting 6-8K words that are already good, maintains quality, focuses effort on quantitative interpretation and the investment thesis, and uses the actual files programmatically.